Code Review, the Claude Code feature that reviews pull requests automatically, is supported on GitHub Enterprise Server (GHES) for Team and Enterprise plans. The reviews are the same ones that github.com repositories receive. To turn it on for GHES repositories, go to **Organization settings > Claude Ship** and enable Code Review, configuring it just as for github.com.